Working with the tags on one particular Datadog host goes through a per-host path that supports `GET`, `POST`, `PUT` and `DELETE`: `/api/v1/tags/hosts/{host}`. For the wider view of all tags by host, drop the host segment and send `GET /api/v1/tags/hosts`. These two entries come from the Datadog API reference in the datadog plugin's `datadog-api` skill, published in Anthropic's claude-tag-plugins repository.

```
GET /api/v1/tags/hosts/{host}   # tags for one host
GET /api/v1/tags/hosts          # all tags by host
```